**Briefing for Admins and Data Teams: Coefficient SuperAgent**

*Subject:* what administrators and data teams control when a company uses Coefficient SuperAgent, a data agent offered in the Claude marketplace.

**Which systems it reaches.** SuperAgent connects only to systems that the company's admin approves. Coefficient's listing gives Salesforce, HubSpot, NetSuite, QuickBooks, Snowflake, Databricks and Tableau as examples of such systems.

**Who sees what.** The listing states that SuperAgent enforces source-level access for every user. It also says the product keeps an audit log covering every question and every answer, and it lists SOC 2 Type II under its enterprise readiness claims.

**The data team's role.** According to the listing, SuperAgent learns the company's systems, metrics, business rules and fiscal calendar. That learned context is open to the data team, which can review it and certify it. Coefficient's stated aim for this step is that each answer reflects how the business actually operates.

**What users need on day one.** Each person signs in with a work account. The workspace must have one or more data sources connected. A user whose workspace lacks a connection can get the link to set one up from SuperAgent itself.

**Division of responsibility in brief.** The admin decides which systems are approved, the data team can certify the business context, and individual users sign in with their work accounts and ask questions under the source-level access that, per the listing, applies to each of them.